House style at a karaoke playlist startup says workflow logic is written as inline JavaScript, never as piped commands. Now a GitHub Actions job must obtain signed proof of its identity before calling the Claude API, and the developer wants a step that follows the convention.

Workload Identity Federation (WIF) needs a GitHub OIDC token saved to a file, to be exchanged for a short-lived Anthropic access token. The `actions/github-script@v8` action can fetch it through `core.getIDToken(audience)`:

```yaml
- name: Fetch GitHub OIDC token
  uses: actions/github-script@v8
  with:
    script: |
      const fs = require('fs');
      const token = await core.getIDToken('https://api.anthropic.com');
      fs.writeFileSync('/tmp/gha-jwt', token);
```

The first line of the script loads `fs`. The second awaits a JSON Web Token (JWT) whose audience is `https://api.anthropic.com`, and the third writes it to `/tmp/gha-jwt`. The workflow or job must also declare `id-token: write`, since GitHub issues identity tokens only to jobs that request them.